**Q: When Anthropic studies how people use its products with that Clio tool, do personal details end up in the findings? I assumed somebody has to go through and black them out by hand.**

The removal is automatic. When Anthropic uses Clio, its privacy-preserving analysis system, for research or to analyze product usage in aggregate, the system itself anonymizes and aggregates the information. It extracts only general patterns and trends, and it omits private or sensitive details. In those uses, Anthropic employees also get no access through Clio to raw user conversations. This description applies to research and aggregate usage analysis. A different version of Clio serves Anthropic's safety systems, and its results can be linked back to individual accounts under strict access controls.